**A partial badge or a low case count in a hill-climbing report**

An `N/M cases` badge on a variant's row, or a case count lower than expected, is how a report looks when it was built in the middle of an eval round. The badge comes from the full viewer (`build-report.mjs`); the lite report (`build-report-lite.mjs`) has only the smaller count. In both, the scores cover only the cases finished at build time, so don't publish them. In `/claude-api hillclimb`, part of the claude-api skill, the rule is to wait for the eval runner to exit and then run the report builder.